Matching a Claude API workload to a level of service starts with two questions. Is the work asynchronous and able to wait, or better kept outside your normal capacity? Then the Batch tier suits it best. Does your organization already have a capacity commitment? Only then is Priority Tier an option, as new commitments aren't for sale. Everyday work, whether being piloted or scaled, belongs on the default, the Standard tier. Together these three make up Anthropic's service tiers, which are legacy.